**Q: Pointing our existing Argo CD Application at a new MCP tunnel after a compromise (Claude Enterprise). What do I do with `setup.skip` and automated sync?**

Record your current `setup.skip` value, then set:

```yaml
setup.skip: false
```

Leave it that way through the first successful sync. After that sync, restore the value you recorded and restore automated sync, which you turned off before stopping the old stack.

Make all the value changes in the Application itself, including `tunnel.id`, `tunnel.domain` and `tunnel.connectTokenSecret`, once the Owner has created the new tunnel. Keep the Application's name, which is safe to reuse because its stack is stopped. If the old tunnel's banner said "This is a beta tunnel," its Helm values aren't reused, and you start from new ones.